**My colleague was typing on her phone, yet our hook logged `"cli"`. Which app is that field describing?**

*She had a session running on her laptop and was steering it remotely.*

That result is possible. When a user controls a session on their computer from a phone, the Inference hooks `source.client` value can be the computer's, such as `"cli"`.

More generally, the meaning depends on the frame type that your AI security server receives. In prompt frames (sent before inference) and tool call frames (sent before tool calls run), `source.client` normally describes the app that sent the user's latest message. In a file frame (sent before a checked file is stored), it describes the app that uploaded the file. Treat it as advisory metadata. Inference hooks are limited to Claude Enterprise organizations.